Five developers at an insurance startup each build a different Claude agent, and all of the agents need the same packaged claims-summary procedure. So far, its author has emailed a zip file to each teammate whenever the procedure changed.

The procedure is an Agent Skill, a directory with `SKILL.md` and any bundled files, and the Skills API on Claude Platform is the way to distribute it. Distribution through the Skills API is workspace-scoped: a Skill uploaded through the API is available to all members of that workspace. The author uploads it, and the four teammates in the same workspace can use it without receiving a copy. The API has endpoints for upload, versioning and management.

One condition applies. Sharing works differently on Claude Models on Google Cloud (Anthropic managed), so a team on that platform should not assume the same workspace-wide behavior.